**Q: I maintain a config file mapping cloud platforms to feature support. Do the Google Cloud variants and Foundry each need a separate entry for on-demand compaction?**

Three of them can point to one entry. Claude Models on Google Cloud (Anthropic managed), Claude Models on Google Cloud (Google managed) and Microsoft Foundry (hosted on Anthropic) have identical availability for on-demand compaction, the feature that returns a conversation summary when you send the `compaction` parameter. In all three, the API is the Messages API, the status is Beta, and the same 17 models are listed. Microsoft Foundry (hosted on Azure) does need its own entry: it is also Beta on the Messages API, but with seven models. Record `compact-2026-09-04` as the required beta header for all four offerings.